**Which template a quote uses and what fills it**

Because a quote counts as a controlled document under `shared/artifact-style.md`, the house style of Anthropic's Claude for Manufacturing plugin does not apply to it. The plant's own template, collected by the `onboarding` skill, is used. Into it go the line items and prices, quantity breaks, lead time, validity period and the list of assumptions and exclusions. Payment, freight, packaging and liability terms follow the customer's wording, with the plant's standard covering any term left unstated. The result is the customer-facing quote of the `quote-build` skill.